**I launched Claude Code from `/app` inside my container and put my instructions in `/CLAUDE.md`. Claude acts like it never saw them. What's going on?**

The file is sitting in the one directory that gets skipped. When a session starts, Claude Code loads `CLAUDE.md` (your persistent instructions) and `CLAUDE.local.md` (your personal per-project notes) from the current working directory and from the directories above it. The upward check leaves out the filesystem root, though, so `/CLAUDE.md` isn't picked up when you start in `/app`.

Move the file into the directory you launch from:

```text
/app/CLAUDE.md
```

Start Claude Code in `/app` again and the instructions load at launch.